Every night, a market-research firm generates very long reports with Claude. Nobody watches the text appear, so the job makes an ordinary request and waits. After raising `max_tokens` to allow longer reports, the developer needs a way to keep the request from timing out, without rewriting the code that handles the result.

For Claude Messages API requests with large `max_tokens` values, the Anthropic SDK requires streaming to avoid HTTP timeouts. Streaming sends the response incrementally as server-sent events, but the job doesn't have to handle those events. The SDK can stream internally and return the complete `Message` object, identical to what `client.messages.create()` returns in Python. The Python approach is to open `client.messages.stream()` and call `stream.get_final_message()`. Because the returned object is the same, the report-saving code keeps working unchanged.